**Can I hide just one of the skills that ship with Claude Code, or is it all or nothing?**

Both options exist. Bundled skills are the prompt-based skills included with Claude Code, such as `/debug`, `/batch`, and `/code-review`. Setting `disableBundledSkills` to `true` turns bundled skills off as a group. To hide only one, set that skill to `"off"` in the `skillOverrides` setting.

Note one exception: the `/doctor` setup checkup can still be typed when `disableBundledSkills` is on. Hiding it takes either a `skillOverrides` entry of `"doctor": "off"` or the `DISABLE_DOCTOR_COMMAND` environment variable.